Get Messages Usage Report is an organization endpoint listed in the Claude API beta reference. A GET request to its path produces a report of how much the organization has used the Messages API, with the figures aggregated into time buckets. The reference labels this endpoint [Legacy].

```
GET /v1/organizations/usage_report/messages
```